The Plugin object is what the Update Plugin endpoint (`POST /v1/organizations/plugins/{plugin_id}`) of the Claude Enterprise Plugins API returns, with HTTP 200, after a successful request. Its fields include `id`, `name`, `display_name`, `components`, `content_scan`, `latest_version_id`, `served_version_id`, `served_version_pinned`, `marketplace_id` and `owner`. An excerpt of such a response follows.

```json
{
  "id": "plugin_01JyHfbRkZvD1gW7oTqXc3Ne",
  "name": "code-review-helper",
  "display_name": "Code Review Helper",
  "served_version_id": "pluginver_01K9wPcHd4Rm2Tx8Vq6Ln3Sb",
  "served_version_pinned": true
}
```